Memory versions in the beta Bedrock API of the Claude Platform are reached through the `/memory_versions` path of a memory store. List Memory Versions is a `GET` on that path, and Retrieve a Memory Version is a `GET` that adds `{memory_version_id}`. Redact a Memory Version is a `POST` ending in `/redact`.

```
GET  /anthropic/v1/memory_stores/{memory_store_id}/memory_versions
GET  /anthropic/v1/memory_stores/{memory_store_id}/memory_versions/{memory_version_id}
POST /anthropic/v1/memory_stores/{memory_store_id}/memory_versions/{memory_version_id}/redact
```